How large must the effect of one prompt edit be before it counts as real? In a Claude-powered app whose prompt generates the scored artifact, such as a memory store or synthesized corpus, it has to exceed the spread that appears when nothing is edited at all. That spread comes from regenerating the baseline two or three times from the identical prompt and applying identical scoring to each result. These no-change rebuilds belong ahead of the first round of the hillclimb, the edit-and-re-run loop against a fixed eval.